**Am I right that Fred, the Fireflies assistant, can draw on more than meeting transcripts when Claude gives it a job?**

You are. According to the Fireflies listing in the Claude marketplace, Fred, the Fireflies AI assistant, pulls in the apps you have connected, with Slack, Gmail and Notion given as examples, plus your calendar and the web. On the meeting side, the listing says that Fred reads dozens of meetings at a time and compares what was said across them. A sample request from the listing combines both kinds of material: "Prepare me for tomorrow's call with Acme from our past meetings and Slack threads."